Deciding which pull requests Claude may approve alone and which need deeper human sign-off comes down to a policy file that a team writes and keeps in its repository. Routine changes can pass without a person only if that policy permits. Decisions may draw on signals such as Code Review findings or the team's own natural-language classifiers. Anthropic likens the arrangement to a smarter CODEOWNERS file, and the beta agent in Claude Ship that enforces it is Claude Approvals.